An international outdoor gear brand runs two lookups over content in several languages. Its product experts search a technical archive and want the best possible matches, while the storefront's suggestion box fires constantly and has to stay fast and cheap.

Both features rest on text embeddings, numbers that capture meaning for similarity comparison. Anthropic offers no embedding model, so a Claude Platform developer might turn to Voyage AI by MongoDB. For the expert archive, `voyage-4-large` gives the best general-purpose and multilingual retrieval quality, and `voyage-4` is the middle option that balances quality and efficiency. For the storefront, `voyage-4-lite` is optimized for latency and cost. If the storefront also reorders results by relevance to the query, `rerank-3-lite` is the reranker with the same optimization, called with `rerank()`.

```python
import voyageai

vo = voyageai.Client()
result = vo.embed(["Chaqueta impermeable ligera"], model="voyage-4-lite", input_type="document")
```